Brewers at a craft beer company mention Claude in Slack all day, yet the per-person activity digest that their developer built shows none of those exchanges. His request to the Compliance API names each brewer's ID.

The filter is the cause. On `GET /v1/compliance/apps/sessions/remote`, the list of cloud sessions, `user_ids[]` matches only a session's owning `user`. A Claude Tag session started by a Slack mention is owned by an agent, so its `user` is `null`. Every agent-owned session drops out whenever `user_ids[]` is set.

To include them, he omits `user_ids[]` and lists organization-wide, which has no prerequisite. Where a user filter is still wanted, it accepts 1–10 IDs obtained from the List organization users endpoint. The list is available to Claude Enterprise organizations through a Compliance Access Key with `read:compliance_user_data`.